Two colleagues at a game studio want to try reaching a private service from Claude. One already runs a build-status MCP server, and the other has nothing to expose yet. They wonder whether the same setup can serve both.

It can. In Anthropic's mcp-tunnels plugin, the `/create-docker-mcp-tunnel` command has an upstream step, where the upstream is the MCP server that sits behind the tunnel. For the colleague with nothing yet, it scaffolds a verifiable FastMCP sample server, which runs as the optional `hello-mcp` container. For the one with a build-status server, it wires up that existing server instead.

Next, the command writes two files. `mcp-proxy.yaml` is the proxy config. `docker-compose.yaml` defines the stack with digest-pinned images, meaning each image is fixed by its digest, and includes cloudflared, the tunnel agent.